# Worked example: scheduling a sales-assisted move from Claude Team to Enterprise

An engineering firm on the Claude Team plan is arranging an invoiced Enterprise agreement with an Anthropic account executive. Of the two upgrade routes, self-serve and sales-assisted, the firm's situation matches the sales-assisted one, which runs through the Anthropic sales team and has its own steps and timing. The firm also intends to use single sign-on (SSO) with Microsoft Entra ID.

**Before countersignature.** The firm's admin and the account executive agree on a go-live time, which should be settled before the contract is countersigned. The contracted start date is a Tuesday.

**Tuesday, the start date.** With the agreement countersigned, the organization is provisioned. Nobody at the firm can access Claude while provisioning is in progress, and activation may not finish until later in the day. The admin warns staff in advance and announces the rollout for Wednesday, the next business morning.

**Wednesday morning.** With the migration complete, everyone logs out and logs back in, admins and standard users alike. Doing so refreshes each session and clears any cached legacy settings.

**Identity setup.** The admin allows 24–48 hours for the DNS changes used in domain verification to propagate globally, although many such changes take effect within 10 minutes. For SCIM provisioning, which syncs changes from the identity provider, Microsoft Entra ID pushes updates approximately every 40 minutes; Okta syncs more frequently. Staff get one more notice, because turning on SSO forces existing users to log out and log back in.